**Q: Scripting our setup in Python. What config value turns a Claude Managed Agents environment into a self-hosted one?**

Pass `config={"type": "self_hosted"}`, with an underscore, to the beta environments call in the Python SDK:

```python
import anthropic

client = anthropic.Anthropic()

environment = client.beta.environments.create(
    name="self-hosted", config={"type": "self_hosted"}
)
print(environment.id)
```

The returned environment has an `id`. Save it, since both your worker (the process that runs tool calls on your infrastructure) and your sessions refer to it.

The Claude Console offers the same thing by hand: open the Environments page, click **Create environment**, and pick **Self-hosted** under **Hosting**. A script can't cover every step of this beta feature, because the environment key that the worker uses on the Claude API can be generated only in the Console.